Transcripts under Enterprise Frontier Safeguards (EFS) include user messages together with any text the platform added to them. They also show Claude's responses and tool calls with their results. Because Transcripts are readable copies of prompts and responses, a customer who holds the bucket can read that added text for requests that lead to a Safety Case. The platform is the business sending the customer's traffic.